Editing a hook in the location the running proxy already uses would put the change in front of live requests, since the self-hosted Agent Proxy in Claude Code executes the hook per request. Place each new or modified version in a fresh location instead: a new hooks folder owned by root, or a new ConfigMap. This applies to the request hook, the executable named `request` that can block or answer requests.